**Setting aside the tools named for tasks, projects, sections and comments, what else does the Todoist plugin for Claude expose?**

Eight more tools appear on the Todoist plugin's Claude marketplace listing: `search`, `fetch`, `fetch-object`, `delete-object`, `find-activity`, `get-overview`, `list-workspaces` and `manage-assignments`. Note that `fetch` and `fetch-object` are listed as two separate tools, and that `delete-object` is the only tool with "delete" in its name. Added to the five task tools, six project tools, three comment tools and two section tools, these eight bring the Todoist plugin's total to 24.